**Q: One of our developers exports `CLAUDE_CODE_AUTO_MODE_MODEL` in his shell profile and says Code sessions in Claude Desktop on 3P pick it up. Is he overriding our classifier model?**

Only on an older version could that happen. `CLAUDE_CODE_AUTO_MODE_MODEL` is Claude Code's environment variable for the Auto mode classifier model. Tasks and Code sessions ignore it when it comes from a user's shell profile, the device's environment variables, or the variables a user saves in Code. Before Claude Desktop 5.11492.0, Code sessions could use a value from those three places, which may be what he remembers. A value in a user's `~/.claude/settings.json` is ignored by tasks and Code sessions as well. Claude Code managed settings on the device are different: from Claude Desktop 5.11492.5, tasks and local Code sessions use a value set there.